Observation-and-suggestion framing is how findings from an eval audit are best worded for the author of a Claude API eval. Each finding states what was observed, why it might matter and one concrete change, and the author decides what to do. Phrases like "you might consider..." are preferred over "this is wrong." The reason is that the author almost always has context the auditor lacks, such as a constraint, a deadline or a deliberate trade-off.